In the Claude API, the term structured outputs refers to schema enforcement within the Messages API. You supply a JSON schema, Claude's response is held to it, and a response that finishes normally is valid and parseable. Structured outputs are not a separate tool. They enhance the response format, the validation of tool parameters, or both. The guarantee covers normal finishes only: output that ends with `stop_reason: "refusal"` may not match the schema, and output that ends with `stop_reason: "max_tokens"` may be incomplete.